**Q: Am I right that something I post in the issue tracker can count as "submitted" under the claude-tag-plugins CLA? If so, can I opt out for a particular message?**

You're right, and there is a way to opt out. The claude-tag-plugins Individual Contributor License Agreement (CLA) v2.2 defines "submitted" as any form of electronic, verbal, or written communication sent to Anthropic or its representatives. Its examples, which are not exhaustive, are electronic mailing lists, source code control systems, and issue tracking systems managed by or on behalf of Anthropic to discuss and improve the Work, meaning the products Anthropic owns or manages.

The definition excludes communication that you conspicuously mark, or otherwise designate in writing, as "Not a Contribution."